After a window reload interrupts a step, Claude Code's VS Code extension continues that step as of version 2.1.274; the setting that disables this is "Claude Code: Continue After Reload". To edit CLAUDE.md files, that version offers Instructions in the Customize menu, while auto-memory toggles, saved memories and memory folders appear under the new Memory entry. Anyone who wants Claude to leave the editor groups it opens in unlocked can use the setting `claudeCode.lockEditorGroups`.